**File-processing packages and shell utilities in the code execution container**

The file-processing set pre-installed for the Claude API code execution tool consists of pyarrow, openpyxl, xlsxwriter, xlrd, pillow, python-pptx, python-docx, pypdf, pdfplumber, pypdfium2, pdf2image, pdfkit, tabula-py, reportlab[pycairo] and Img2pdf. Beyond Python packages, the container offers command-line tools such as unzip, unrar, 7zip, bc, rg (ripgrep), fd and sqlite. Claude can't install more, since the container has no internet access.